`anthropic.` is the provider prefix on every model ID in Claude in Amazon Bedrock, the Messages API served on the `bedrock-mantle` endpoint. It sits at the start of the value in a request's `model` field. Claude Opus 5.5 is therefore `anthropic.claude-opus-5-5`, and Claude Haiku 4.5 is `anthropic.claude-haiku-4-5`. This JSON request body shows the prefix in place.

```json
{
  "model": "anthropic.claude-opus-5-5",
  "max_tokens": 1024,
  "messages": [
    {"role": "user", "content": "Hello, Claude"}
  ]
}
```